**Switching a chatbot from Claude Haiku 4.5 to Claude Haiku 5.5**

*Hi all, we have a support chatbot and a small agent, both on Claude Haiku 4.5. We're about to try Claude Haiku 5.5. Is there a list of what changes for prompting?*

There is: Anthropic's "Prompting Claude Haiku 5.5" describes the differences from Claude Haiku 4.5. For the chatbot, look at system prompt adherence in chatbots and mid-turn user messages. For the agent, early stopping in long agent prompts and JSON output with your own tools are relevant. The guide also covers effort levels, search, verification on coding tasks, and safeguard refusals, for eight topics overall. Read this model-specific guide first and the general techniques in "Prompting best practices" second.